Two people at a veterinary-clinic software vendor each hold a fresh AWS KMS key ARN. One looks after the appointment assistant built on Claude Platform, the other the company's Claude Enterprise organization, and they plan to share one checklist.

One checklist won't work, because customer-managed encryption keys (CMEK), where your own key protects Claude data, are set up differently in each product. On Claude Platform there are three stages: an Organization Admin adds the key in the Claude Console, verifies it, and attaches it to a workspace. On Claude Enterprise, an Owner or Primary Owner adds a single key in claude.ai, and it applies to the whole organization. In both products the final commitment is permanent: a key attached to a workspace, or added to an Enterprise organization, can't be removed or replaced.